Volunteers at a community garden want their Python newsletter script to turn plot-by-plot harvest notes into a friendly monthly summary written by Claude. The coordinator doesn't know which package to add and has started sketching raw web requests by hand.

Anthropic publishes a Python SDK for the Claude API, a library that makes those calls for the script. The package name and the import name are both `anthropic`. One command installs it:

```bash
pip install anthropic
```

The script then brings it in with `import anthropic`, creates a client and sends a message:

```python
import anthropic

client = anthropic.Anthropic()
response = client.messages.create(
    model="claude-opus-5-6",
    max_tokens=1024,
    messages=[{"role": "user", "content": "Summarize these harvest notes: ..."}],
)
```

Called with no arguments, `anthropic.Anthropic()` takes its credentials from the environment, such as the `ANTHROPIC_API_KEY` variable.